**How a spawned helper tells the lead it has finished**

Each helper in the sample run of the Claude Cookbook's async subagents recipe (June 2026, Python SDK, model set to `claude-opus-4-8`) did three things: it slept once using the `sleep` tool, reported once, and waited once with `wait_for_message` for further instructions. The report step addresses the lead by name and carries a short text such as "done, slept 1s", and the tool answers `delivered to ['lead']`. The tool behind that step is `send_message`, called like this:

```
send_message({'recipient_ids': ['lead'], 'content': 'done, slept 1s'})
```